**When legal finishes an assessment with aia-generation, what does my engineering team actually receive? I'm bracing for something like "add oversight."**

You should get something more concrete. In the ai-governance-legal plugin of Anthropic's claude-for-legal repository, the aia-generation skill's handoff to product and engineering is a conditions list with owners and deadlines. The skill uses "add oversight" as its example of what not to write. Its model condition is "add a human review step before any automated email is sent, owner: [product lead], before launch." Each condition in the AI impact assessment is meant to state the action, the person responsible, and when it is due.